**Enforcement status lists in a webhook catch-up**

Listing user profiles by enforcement status is the catch-up check for the user profile group of organization webhooks (Claude API, beta). An enforcement action is a restriction or ban that Anthropic places on a profile. When a profile shows up in none of the lists, no action is open against it. The group's two event types, `user_profile.enforcement_action_opened` and `user_profile.enforcement_action_resolved`, can go in an endpoint's `enabled_events`, but Anthropic doesn't send them.